Copying an old role template saved a developer at a car-wash franchise some time. The template lets a service call `sts:AssumeRole` and nothing else. She intends to use the role for an agent that writes a supply report each week without anyone starting it, on Claude Platform on AWS.

The template is one action short and may name the wrong service. On Claude Platform on AWS, a Managed Agents scheduled deployment (beta) creates each run's session as the IAM role in the agent's `execution_identity`. That role's trust policy, which says who may use the role, needs:

- Service principal: `aws-external-anthropic.amazonaws.com`
- Actions: `sts:AssumeRole` and `sts:SetSourceIdentity`

Both actions are required, so she adds `sts:SetSourceIdentity` and checks the principal. The role's own permissions are a separate list: `aws-external-anthropic:CreateSession`, `sts:GetWebIdentityToken` and `sts:TagGetWebIdentityToken`.